**Datadog incident search, attachments and todos**

`GET /api/v2/incidents/search` searches Datadog incidents with a `query` param, for example:

```
state:active severity:SEV-1
```

`GET/PATCH /api/v2/incidents/{id}/attachments` handles an incident's attachments, such as postmortem links. `GET /api/v2/incidents/{id}/relationships/todos` returns its todo items. The datadog-api skill in Anthropic's claude-tag-plugins repository classes all Datadog incident endpoints, these three included, as unstable/beta, with shapes that may shift.